**Dismissed a flagged session in risk detection by accident (self-hosted Managed Agents). Will the team still get an email about it? We also had no mail configured until last week.**

Only under one condition. Risk detection emails about a session that you dismissed only if a later review flags that session again.

Your mail history matters as well. Any sessions that a daily check found while the server had no `mail` settings are never emailed about, so don't expect a catch-up message covering the period before last week. For sessions found since then, an email goes out when a daily check finds new high-risk ones, provided that the check didn't fail or reach the spend limit.